The IT director of a regional retailer wants to give every employee an AI assistant on their laptop, using the company's existing cloud and the tools his team already manages. He asks what he would have to work with.

Anthropic's June 22, 2026 announcement about Claude Desktop on AWS, Google Cloud, and Microsoft Foundry lists the pieces. IT teams can keep inference, meaning the running of the model, inside their own environment across products. They can deploy Claude Desktop organization-wide with four things: per-user SSO (single sign-on), policy templates for MDM (mobile device management) tools, an offline installer option, and a Microsoft 365 (M365) connector that can run entirely on the device.

One deployment covers chat, Claude Cowork, and Claude Code, so the director can serve store managers and engineers from the same rollout.